# Worked example: connecting a Community connector in Claude

Priya wants Claude to work with her team's task tracker, so she opens the Connectors Directory. The directory holds connectors from Anthropic as well as from third-party developers, and every entry indicates how far Anthropic's review went. Claude's connector labels are Verified, Community and Custom.

The connector she finds carries a **Community** label. She opens its page, where Claude explains what the label means. A third-party developer built this connector, and Anthropic screened it before listing it but didn't review it in depth. Anthropic has no control over the tools this developer offers and can't promise that they will work as intended or remain unchanged.

That leaves the question of trust with Priya. She recognizes the developer as the company that makes her tracker, an organization she trusts, so she continues. Had she not trusted the developer, the right step would have been to stop there.

During authentication, the connector requests permission scopes. Priya reads each one carefully before approving. Afterward, the connector appears in her list at claude.ai/customize/connectors/yours, still labeled **Community**.

Over the following weeks she keeps two habits. She monitors the connector for unexpected changes in tool behavior. She also stays aware of prompt injection risks, meaning instructions planted in content to steer Claude, even though Claude has built-in protections. The same precautions would apply if the connector were Verified or Custom, because they cover any connector built by someone other than Anthropic.